The `container` object appears at the top level of a Claude Messages API response when the code execution tool was used, and its `id` can be reused across requests. The content of that same response follows a pattern: `server_tool_use` blocks, each holding a command that Claude ran, alternate with their tool result blocks, and Claude's text follows them. In the Python SDK, printing the response as JSON shows the whole structure:

```python
import anthropic

client = anthropic.Anthropic()
response = client.messages.create(
    model="claude-opus-5-6",
    max_tokens=4096,
    messages=[{"role": "user", "content": "Run code to compute 987654321 * 123456789"}],
    tools=[{"type": "code_execution_20250825", "name": "code_execution"}],
)
print(response.to_json())
```